**From about 70% to 94% on insurance tickets**

On 68 test tickets spread over 10 insurance support categories, a simple Claude Haiku 5.5 classifier given only category definitions scored roughly 70%. After similar labeled training tickets were retrieved and placed in each prompt, the score was 94%, and results for the majority of categories were perfect or close to it. The change did not remove every mistake, since relevant examples could not settle certain ambiguous edge cases. These figures come from the Claude Cookbook's "Classification with Claude" guide, and the added technique was retrieval-augmented generation, or RAG.